An alert fires at 2 a.m. in a startup where nobody has yet found time to teach @Claude how the team's rotation works. Dele, the engineer on duty, wonders whether he has to finish some configuration before asking for help. With the claude-tag-oncall plugin he does not. Its setup skill, `oncall-init`, writes a team's section of the oncall memory, the shared notes that every channel reuses, but the plugin's README says the rest of the rollout, including handoffs, status updates and investigations, also works without it. If setup hasn't been done, the other skills offer it once. Dele can reply in the alert's thread with "@Claude is this alert real?" now, and later post "@Claude set up oncall" in the team's public monitoring channel.